At a regional bank, a board member asks the security chief whether he can guarantee that the company's new AI agents carry no risk. He cannot, and he needs a better way to describe his job. Jason Clinton, Anthropic's Deputy CISO, offers one in "Zero risk isn't the job: a CISO's guide to agentic AI." He argues that a CISO's responsibility in the age of agentic AI is not to achieve zero risk. The job, in his words, is "to make agentic risk legible and bounded." His reasoning is practical: once risk can be seen and limited, security leaders can deliberately accept what they can manage, "so the business moves on our terms instead of around us." The security chief can tell the board which risks he has accepted and where their limits lie.